**Q: Weird one. The Compliance API answers 404 on a path I've triple-checked. Could my credentials cause a "not found"?**

Yes. On Compliance API endpoints, a request that carries no key, or a key of another type, returns a 404 (Request not authenticated) instead of a 401. The organization settings and Security posture endpoints are the exceptions to this rule.

The recognized key types are the Compliance Access Key (`sk-ant-api01-...`) and the Admin API key (`sk-ant-admin01-...`). Confirm that your client really sends a value in `x-api-key`, then check its prefix. A key of one of those two types that is invalid, deactivated or expired returns a 401, and a valid key with the wrong scopes returns a 403.